Verbatim copies may be made and distributed by anyone, while changes to the document are not allowed: that rule governs the text of a license copyrighted by the Free Software Foundation and dated 29 June 2007. By its own description the license is free and copyleft, and it covers software as well as other kinds of works. It is version 3 of the GNU General Public License, which the anthropics/skills third-party notices reproduce for FFmpeg 7.0.2.